A film-production scheduler lets its main model hand tricky calendar conflicts to a second model for guidance. The developer moves the main model to Claude Fable 5.2 but leaves the second on Claude Fable 5.1, since its answers were already well tested. Every request now fails.

The arrangement is the advisor tool in the Messages API, which is in beta. The main model is the executor, and the one it consults is the advisor. An advisor must be at least as capable as its executor. For a Claude Fable 5.2 or Claude Mythos 5.2 executor, only two advisors qualify: Claude Fable 5.2 and Claude Mythos 5.2. Anything else, Claude Fable 5.1 and Claude Mythos 5.1 included, returns a 400 `invalid_request_error`. The scheduler's fix is to set the advisor's `model` to `claude-fable-5-2`, or to `claude-mythos-5-2` if the organization is verified for that model.